# Case study: an own-brand chatbot that reaches Claude through a cloud platform

A travel app ships an assistant called Pip, which answers its users' support questions. Pip runs on Claude, the company uses Claude through a cloud platform, and the name Claude appears nowhere in the app. The product manager assumed that user profiles, which let Anthropic tell each customer's API traffic apart, were meant only for businesses that resell API access to developers, such as through a gateway.

Reselling is one typical case, and a support chatbot that an app's users talk to is another. What the two share is that the company's customers, called end customers, use Claude through the company's product or platform. Branding doesn't change this. Requests from end customers arrive under the organization that serves them even when those customers never see the name Claude, so Pip's users count as end customers.

The cloud platform affected where the team began. An organization that uses Claude through a cloud platform starts with Anthropic's separate cloud platform guidance for user profiles, so the engineers read that before writing any code.

A second question came up when the product manager drafted a roadmap item for offering zero data retention (ZDR) to end customers. On a cloud platform, an organization that plans to offer ZDR first asks its account team whether it can. The team replaced the roadmap item with that question and held further ZDR planning until the account team answered.